**Q: We were thinking of making the month-end close our first Claude project, since we already track it. Is that a sensible pick by Anthropic's guidance?**

Yes. Anthropic's guide "The AI investment firm" advises starting with one process the team already measures, and it names the month-end close as a common first choice, along with reconciliation and the earnings-night model update.

The next step in the guide is to record the baseline, which means writing down two things about the work as it stands: how long it takes today and how often it's right. For your project, that would be the current duration and accuracy of the close.